**"Session not found" in the Console, but the API returns my Managed Agents session just fine. Is it lost?**

Check the workspace part of the link first. If it reads `default`, as below, while the session lives in a different workspace, the Anthropic Console shows exactly that page:

```
https://platform.claude.com/workspaces/default/agents/sessions/{session_id}
```

The Console will not forward you to the right place automatically. Click the **Search workspaces** button on the "Session not found" page and it will locate the session.

To stop this from recurring, change whatever builds the trace link. Replace `default` with the ID of the workspace that your API key belongs to, which you can copy from the Console URL bar. Keep `default` only for keys in the organization's Default workspace.